Building a health report on his organization's token issuers, Felix notices that the field about key fetching is filled in for most of them and empty for two. He wonders whether empty means broken.

The field is `poll_status` in the `anthropic_federation_issuers` data source of the Anthropic Terraform provider. It gives the live state of Anthropic's polling of the issuer's JWKS (JSON Web Key Set), and it is populated on both single-issuer retrieval and list responses, including for archived issuers.

A null value has several ordinary causes. `poll_status` is typically null for inline-key issuers, which have no polling. It is also typically null when poll status is temporarily unavailable or when polling has not started yet. Felix can check whether the two issuers hold their keys in `jwks.inline`, and his report should allow for a null `poll_status`.